After a long debugging run, a QA engineer notices that her agent's summarized history has lost the error messages and file paths she cares about. She wants a say in what survives.

In the Claude Agent SDK, older history is summarized by compaction, and the compactor reads CLAUDE.md like any other context. She can add a section to the project's CLAUDE.md that says what to preserve:

```markdown
# Summary instructions

When summarizing this conversation, always preserve:
- The current task objective and acceptance criteria
- File paths that have been read or modified
- Test results and error messages
- Decisions made and the reasoning behind them
```

The header name has no special meaning. The compactor matches on intent, so any clear label works in place of `# Summary instructions`.